**cURL for deleting one chat?**

*Compliance API, Claude Enterprise. I have the chat ID. What do I send?*

Use the `DELETE` method on `/v1/compliance/apps/chats/{chat_id}`, where the ID has the form `claude_chat_...`. Put your Compliance Access Key in `x-api-key` and set `anthropic-version` to `2026-10-21`:

```bash
curl --fail-with-body -sS -X DELETE \
  "https://api.anthropic.com/v1/compliance/apps/chats/claude_chat_01H5CWunD7RpVJ5bHa8RCkja" \
  -H "x-api-key: $ANTHROPIC_COMPLIANCE_ACCESS_KEY" \
  -H "anthropic-version: 2026-10-21"
```

The key must have the `delete:compliance_user_data` scope. This call permanently removes the chat, its messages, and attached files. Deleting a file, a project document, or a project follows the same pattern: the method and headers stay as shown, and just the URL differs.